**Why long Claude Code sessions stopped refusing new agents**

Two hundred was the number of subagents that a single Claude Code session could spawn before it began refusing new ones, a ceiling that long-running sessions could reach. That refusal ended with version 2.1.224. Limits on concurrency and on depth remain in force, but the 200-subagent-per-session spawn cap itself was removed in that release.